A ski rental owner whose books close in June types, "Estimate my tax from last quarter's profit." The phrase could point to the calendar or to her own accounting year, and her accountant has to know which was used.

For businesses on MYOB, the tax-season-organizer skill in Anthropic's Small Business plugin sets a default. Any reference to "last quarter" or "FYTD" (financial year to date) means the financial year, not the calendar year, unless the owner says otherwise. The skill tells Claude to resolve the business's financial-year dates once, before pulling the profit and loss report, and to reuse those dates afterward.

One more step applies when the financial year is not the calendar year, as in her case. Claude says which basis the estimate is on, because the accountant needs that stated.